On Monday, Oskar returned to a cloud session in Claude Code on the web that he had left on Friday. The session was no longer running. He only wanted to read a migration file that Claude had linked in the chat, and his habit was to send a throwaway message first to get the session going.

Version 2.1.334 of Claude Code (December 1, 2026) improved this case. File links in the chat, and Open file in the Changes pane, became able to start a cloud session that wasn't running and then open the file.

Oskar has two ways in. He can click the file's link where Claude mentioned it in the chat, or he can find the file in the Changes pane and choose Open file. Either one can start the session and then show him the file.